Members of a Claude Enterprise group with a pooled budget (a shared monthly amount, in beta) are never shown the amount or the name of the group. Their experience stays the same until their personal monthly spend limit is reached or all pools they can use are empty. A message then appears in the message box, and when the pool is the cause it says the team's shared budget has run out. Users can ask for more, and the request lands under Review requests, by clicking "Request more."